**Briefing: four agentic coding priorities for 2026**

*Subject:* the recommendations that Anthropic's 2026 Agentic Coding Trends Report makes to organizations planning their 2026 priorities. Agentic coding is development in which AI agents write code and people orchestrate them.

*Recommendation.* The report names four areas that, in its view, demand immediate attention. In the report's order, they are:

1. **Multi-agent coordination.** Organizations should master the coordination of multiple agents in order to handle complexity that single-agent systems cannot address.
2. **Human-agent oversight.** Oversight should be scaled through AI-automated review systems, which focus human attention where it matters most.
3. **Use beyond engineering.** Agentic coding should be extended past engineering so that it empowers domain experts across departments.
4. **Security architecture.** Security should be embedded as a part of agentic system design from the earliest stages.

Each item pairs an action with a purpose or a condition. Coordination answers a limit of single-agent systems, review systems direct where people look, the extension beyond engineering serves domain experts, and the security item specifies timing.

*Stakes.* The report also makes a forecast about how organizations will fare depending on their posture. Those that treat agentic coding as a strategic priority in 2026, it says, will define what becomes possible. Those that treat it as an incremental productivity tool "will discover they are competing in a game with new rules." This is Anthropic's prediction for the year and not a measured outcome.